Loading a team's coding standards and resolving review feedback on an open pull request are two separate jobs, and each has its own skill. Standards are handled by `get-qodo-rules`, while pull request feedback from Qodo is handled by `qodo-pr-resolver`. Together these are the two core skills in Qodo Skills, the claude.com marketplace plugin that links Claude Code with the Qodo platform.